**Briefing: accounts, saved items and alerts in RailCore**

*What it is.* RailCore is a Claude marketplace connector, listed on claude.com, that brings live and timetable data for Indian Railways into a Claude conversation. Beyond one-off answers on running status, station boards, trains between stations, seats, fares, coach position and PNR status, it supports saved trips and alerts.

*Sign-in.* The connector requires a RailCore account. A user without one can create it during the sign-in step.

*What the account holds.* Saved trips, train watches and preferences belong to the RailCore account.

*Alerts.* Two kinds of ongoing monitoring are offered. A PNR, the reference for a booking, can be checked once or tracked, and tracking brings an alert when the waitlist moves or the chart is prepared. A train can be watched, which tells the user when it reaches a station.

*Related tools.* Among the tools RailCore lists are `list_my_trips`, `list_my_watches`, `stop_watching_train`, `get_my_preferences` and `set_my_preferences`. The list also includes `read_ticket_text` and `railmadad_complaint_draft`.

*Disconnecting.* A user can remove Claude's connection whenever they choose. The setting is on railcore.tech, reached through Account, then Sign-in and security, then Connected apps.